A developer named Tomás adds a "write nothing between tool calls" rule to his Claude API agent's system prompt, sees accuracy go up, and concludes that silence makes the model smarter. The Claude Cookbook's latency optimization eval, published November 2, 2026, gives a reason to doubt that. It added this instruction for Opus 5.5 at medium effort:

```
Write no text outside your tool calls: no plans, notes, summaries or explanations. Nobody reads that text, and the customer waits while you write it. Fill in the recorder call's arguments exactly as the manual asks.
```

Accuracy rose by a significant 1.2 points, from 98.4% to 99.5% of tasks correct. The gain may have come from the last sentence, which tells the model to fill in the recorder tool's arguments exactly, and not from cutting commentary. Tomás should check whether his own rule also carries guidance about tool arguments before he credits the silence.